A "Contribution", as the claude-tag-plugins Individual Contributor License Agreement v2.2 defines it, is any original work of authorship that the Contributor intentionally submits to Anthropic for inclusion in, or documentation of, any of the products Anthropic owns or manages. Modifications or additions to an existing work are included. The agreement calls those Anthropic products the "Work".